**`PermissionDenied` hooks**

`PermissionDenied` is a Claude Code hook event for auto-mode denials. It can't block, and Claude Code ignores the hook's exit code and stderr because the denial has already occurred. The hook can return JSON with `hookSpecificOutput.retry: true`, which tells the model it may retry. For no-verdict denials, however, Claude Code disregards `retry: true`.